# Questions and Answers: Concurrent Editing in a Collaborative Zoom App

These answers follow the Collaborative Apps guide in the Zoom plugin, a partner-built Claude plugin in Anthropic's knowledge-work-plugins repository.

**Which synchronization pattern fits a shared text editor or whiteboard?**
CRDT sync, the guide's conflict-free pattern, is the one it calls best for concurrent editing of text and drawings. It pairs Y.js with WebRTC, and its complexity rating is high.

**What does the setup look like?**
The app creates a Y.js document and connects it to a WebRTC provider, using the meeting UUID from the Zoom Apps SDK as the room name.

```javascript
import * as Y from 'yjs';
import { WebrtcProvider } from 'y-webrtc';

const { meetingUUID } = await zoomSdk.getMeetingUUID();
const ydoc = new Y.Doc();
const provider = new WebrtcProvider(meetingUUID, ydoc);
// Changes sync automatically via CRDT
```

**How does that differ from SDK messaging in code?**
With SDK messaging, another of the guide's patterns, the app sends and receives each change itself. It connects, posts a JSON string as the payload, and parses incoming payloads in an `onMessage` listener.

```javascript
await zoomSdk.connect();

await zoomSdk.postMessage({
  payload: JSON.stringify({ type: 'vote', option: 'A' })
});

zoomSdk.addEventListener('onMessage', (event) => {
  const data = JSON.parse(event.payload);
  applyChange(data);
});
```

The CRDT example has no such send or receive calls, since changes sync automatically once the provider exists.

**Does the guide link any sample code?**
It does. The sample app it points to is at https://github.com/zoom/zoomapps-texteditor-vuejs.